**Q: I used to manage Code Review from its own settings and now I can't find them. Where did they go, and why can't my teammate open the page?**

Code Review's settings moved to the Claude Ship page. Open **Organization settings > Claude Ship**, at claude.ai/admin-settings/claude-ship. That page holds the settings for Claude Ship, the set of GitHub pull request agents on Team and Enterprise plans made up of Code Review, PR Steward, and Claude Approvals.

Your teammate most likely lacks the access it requires: either an Owner role or the Claude Ship Admin permission. On the Enterprise plan, an Owner can give that permission to other members so that they can manage Claude Ship.